For any task, you can hand it to an AI model, give the model the context it lacks, or look for help somewhere else. Picking among those options takes a sense of which subjects the model has absorbed plenty about and which it has barely met. Claude Academy's AI Capabilities and Limitations course ties this judgment about knowledge unevenness to the part of the 4D framework called Delegation.